The two founders of a genealogy-search app have decided to replace any Claude key that would otherwise live forever. Neither knows which keys those are, and the names give no hint.

The Admin API reports this on each key. The `expires_at` field holds the time at which the key expires, and it is `null` when the key has no expiration. In the Python SDK, the check looks like this:

```python
client = anthropic.Anthropic()

for api_key in client.organization.api_keys.list(limit=10, status="active"):
    if api_key.expires_at is None:
        print(f"{api_key.id}: {api_key.name} never expires")
```

The loop pulls additional pages by itself, so `limit=10` doesn't cut the result short. Leaving out `workspace_id` matters for a complete answer: keys scoped to the organization aren't returned under any workspace filter. Keys that the script skips have a date in `expires_at`.